**Q: Moving a prototype over to Claude in Amazon Bedrock. Can I keep my model ID strings and assume every feature carries over?**

Neither assumption is safe. Claude in Amazon Bedrock uses model IDs that begin with the prefix `anthropic.`, so update the strings to that form. The SDK client for this platform is `AnthropicBedrockMantle`, documented per language along with its authentication paths. Feature availability and regions are documented specifically for Claude in Amazon Bedrock, so check each feature your prototype depends on, and the region you plan to use, at `https://platform.claude.com/docs/en/build-with-claude/claude-in-amazon-bedrock.md`. Take care with the similar name `AnthropicBedrock`: that client belongs to the legacy `bedrock-runtime` integration.